# Design note: retry and stop rules for a Claude Tag credential sync job

**Context.** The job keeps a Claude Tag Bundle's credentials in step with a list of services. A credential is a secret that the Bundle holds for an outside service and that Claude Tag adds to a session's requests. New ones are added with the beta endpoint `POST /v1/organizations/claude_tag/bundles/{bundle_id}/credentials`.

**Retry after a timeout or a 5xx.** The create request can be sent again in those cases, and it returns 409 if the credential was already stored. The job inspects the code of any 409. `credential_already_exists` tells it that the Bundle has another credential with the same `allowed_hosts` and `path_prefixes`. That pair is what the conflict is judged on, so the job uses it as the key for its own list.

**Stop on a full Bundle.** `credential_limit_exceeded` (400) reports that the Bundle has reached the number of credentials it can hold. No operation other than a create returns it. The job halts further creates for that Bundle.

**Escalate network rules.** `credential_host_restricted` (400) comes from a network rule of the organization that blocks a requested host or requires approval for requests to it. Resending the same body does not alter the rule, so the job reports the host list to a person.

**Keep the secret available for updates.** `credential_auth_required` (400) applies to an update that omits the secret while doing one of two things: letting the credential match a request that it did not match before, or changing a setting in `auth`. Adding a host is an instance of the first. No response ever returns the secret, so the job cannot read it back from Claude Tag and has to take it from its own store.